A lab manager is clearing a Mac for its next user. A year ago she pointed the Claude Science desktop app at a different folder for its projects, and she later saved some spreadsheets there herself.

Before uninstalling, she checks **Settings > Storage > Data location**. When it shows a non-default folder, that folder holds the current projects. The default folder (`~/.claude-science`, or `%USERPROFILE%\.claude-science` on Windows) still holds her environments and sign-in, and possibly projects from before the change. Removing all data means moving her spreadsheets out of the Data location folder, deleting it, and deleting the default folder too. Files in folders she granted Claude access to aren't affected unless they're inside the Data location folder.

The app has closed (standalone access ended December 16, 2026, or January 8, 2027 for Enterprise), so she first adds her work at claude.ai/move-claude-science.